Hannah runs a small tutoring business and writes its scheduling software herself. She is midway through a task on her laptop when she has to leave for the train, and she wants to carry on from her phone.

In Claude Code on desktop, the button she needs is labeled "Continue with Claude Code on the web". It moves a local desktop app session to the cloud. After pressing it, Hannah can pick up the task she started on the desktop app from the web, or from her phone with the Claude mobile app. Anthropic announced the button on February 20, 2026, alongside the `/desktop` command, which handles a different move: bringing a session from the Claude Code command-line interface into the desktop app with its full context.